**Change plan: new tokens for a Helm MCP tunnel install called `edge-tunnel`**

**Purpose.** Give a Claude Enterprise MCP tunnel install, whose stored ID was wrong, credentials for the correct tunnel. The setup component created this install's certificate authority (CA), and its connect token isn't on the correct tunnel's page.

**Naming.** Helm commands for this correction assume `values.yaml` and the name `mcp-tunnel` unless a step differs. This install has another name, so `edge-tunnel` replaces `mcp-tunnel` in every step and command, including related procedures.

**Step 1: connect token.** Note the old Secret's name in `tunnel.connectTokenSecret`, then store the Owner's token in a timestamped Secret and point `tunnel.connectTokenSecret` at the printed name.

```bash
(
  printf 'Connect token: '; read -rs TOKEN; echo
  [ -n "$TOKEN" ] && printf %s "$TOKEN" |
    kubectl -n edge-tunnel create secret generic "tunnel-connect-$(date +%Y%m%d%H%M)" \
      --from-file=connect-token=/dev/stdin
)
```

**Step 2: room for the CA.** The CA must fit under the tunnel maximums. If the Owner finds two other unrevoked CAs under **Certificates**, revoke an unused certificate on that tunnel.

**Step 3: setup token.** Ask the Owner for a setup token on the correct tunnel. Its Secret has the fixed name `tunnel-setup`, so delete any old one first.

```bash
kubectl -n edge-tunnel delete secret tunnel-setup --ignore-not-found
(
  printf 'Setup token: '; read -rs TOKEN; echo
  [ -n "$TOKEN" ] && printf %s "$TOKEN" |
    kubectl -n edge-tunnel create secret generic tunnel-setup \
      --from-file=setup-token=/dev/stdin
)
```

Success looks like `secret/tunnel-setup created`.

**Note for reviewers.** Both token commands prompt inside a subshell, read silently with `read -rs TOKEN`, and pipe the value to `kubectl` through `/dev/stdin`. An empty entry fails `[ -n "$TOKEN" ]`, so no Secret is created.